"The State of Cybersecurity," an Anthropic webinar scheduled for Nov 5, 2026, was announced as drawing on the threat research that Anthropic has published. Speakers from Anthropic were to walk through what that research shows about how attackers use AI. The announcement paired this with a second topic, namely the changes that security leaders are making in their programs as a result.